A sailing school has approved the set of notes its route-briefing agent relies on and wants instructors to start conversations with the agent without changing those notes. The developer denies the instructors' role four actions and asks whether that is airtight:

```text
aws-external-anthropic:CreateMemoryStore
aws-external-anthropic:UpdateMemoryStore
aws-external-anthropic:ArchiveMemoryStore
aws-external-anthropic:DeleteMemoryStore
```

On Claude Platform on AWS, these AWS IAM denies close every write route under `/v1/memory_stores`, but one indirect path stays open. A principal with `CreateSession` (`POST /v1/sessions`) can still attach a memory store to a session with `read_write` access, and `read_write` is the default. That session's agent can then write to the store. Since instructors hold `CreateSession`, the school has to account for which stores their sessions attach and with what access.